**I removed a plugin in the Claude for Government admin portal, yet a colleague's open chat is still using it. Did the removal fail?**

Probably not. A removal reaches a member when Claude Desktop next syncs the organization's plugin list. From that sync on, any new chat, task, or Code session is unable to use the plugin. One that was already open is different: to stop the plugin there, your colleague has to fully quit Claude Desktop and reopen it.

Check two other things as well. Make sure you saved the change after clicking the remove icon, and look at the app version, since Claude Desktop earlier than 1.46388.1 keeps the plugin until the member removes it.